A translation agency uses self-hosted Claude Managed Agents to localize a help center, with one agent for each article. One job starts 200 agents, yet only 64 are active at a time. When the same session has three such jobs going, the total stops at 128.

Two settings for dynamic workflow runs (runs that start multiple agents) explain those numbers. `workflows.max_live_threads_per_run` (`CMA_WORKFLOWS__MAX_LIVE_THREADS_PER_RUN`) caps how many agents a single run can have at once. Its default is `64`, and the other agents wait. `workflows.max_live_threads` (`CMA_WORKFLOWS__MAX_LIVE_THREADS`) caps the agents that all of one session's runs can have at once, with a default of `128`.

Both accept a minimum of `1`. The maximum is `2000` on a server with `store.backend: postgres` and `128` with `memory`. To have all 200 agents of one job live together, the agency needs `postgres` and must raise both values in the YAML settings file.